**Does canceling a self-hosted worker mirror the agent's memory folder back to the store exactly, the way a full sync would?**

Only partly. In Managed Agents (beta), a self-hosted worker that is canceled during a session shuts the session down before exiting, just as it would if you had stopped that session. When memory stores are attached, this teardown uploads files that are new or changed and then removes the local store directories. Deletions are not sent. Suppose the agent added one memory, edited another and deleted a third: the addition and the edit reach the store, while the third memory remains there unless an earlier sync had already deleted it from the store.